**Q: Our Claude Code usage goes to OpenTelemetry. I want a dashboard of which MCP tools, skills and plugins people use. I only need the names, not the arguments passed to the tools. Is there a switch for that?**

`OTEL_LOG_TOOL_NAMES` does this. Claude Code 2.1.352 (December 17, 2026) added it to log MCP, skill and plugin names in OpenTelemetry events while leaving tool inputs out.

The names appear in these events:

- OpenTelemetry's tool events
- `skill_activated` events
- `plugin_loaded` events

That fits your dashboard, since you get the names to count and no tool inputs come along with them. It requires Claude Code 2.1.352 or later, which `claude --version` can confirm.